An engineering lead at a regional airline, Tomás, has a question before sprint planning. His developers could write the support chat screens from scratch for Android and again for iOS, or they could reuse the web bot. He needs to know whether reuse suits his case.

The partner-built Zoom plugin for Claude, in the GitHub repository anthropics/knowledge-work-plugins, names three situations that fit its "Virtual Agent Campaign Web and Mobile Wrapper" flow:

- The team already runs a campaign-based web embed and needs consistent mobile behavior.
- The team needs native app callbacks for exit or support handoff while keeping the web bot logic.
- The team wants to avoid rebuilding the bot UI natively on each platform.

Tomás compares his project with that list. His site already embeds a Zoom Virtual Agent campaign, and he does not want two native rebuilds, so the first and third situations describe him.